The Verification Portal caps the number of cloud accounts and projects you can link for user profiles, Anthropic's way of attributing Claude requests to individual end customers. The links in question connect AWS accounts used with Amazon Bedrock, or Google Cloud projects used with Claude Models on Google Cloud (Google managed), to the organization that creates the profiles. Going beyond the cap means contacting your Anthropic account team.